**New to this: what's the right order of steps for tidying up a session whose agent started workflow runs?**

For a Claude Managed Agents session (beta) with dynamic workflow runs, which are multi-thread jobs the agent launches, close the runs first and remove the session second.

1. End every open run. Either send a `user.message` asking the agent to stop its runs, or wait until each run has produced `workflow_run.status_ended`.
2. Wait for the session to be `idle`.
3. Send the archive or delete request.

Be careful with the waiting option: a paused run might not end by itself, so asking the agent to stop is the better choice there. A `user.message` returns 400 while the session is `idle` with `budget_reached`, until you raise or remove the budget.